# Timeline: one version's scan, before, during and after an allowance

This illustrative sequence follows a pinned, organization-owned plugin in a Claude Enterprise organization with content scanning turned on. The Plugins API reports each version's scan in `content_scan`.

**Monday.** CI uploads a build, and the scan ends `completed` with `fail`. Only two results clear a build for promotion: `null`, where there is no scan to check, and `completed` with `pass` or `warn`. The pipeline therefore holds the build back for this run and keeps its version ID. It still continues to the step that sets the served version, sending the ID of the version it wants served.

**Tuesday.** An organization owner reviews the finding in claude.ai and allows the version. A member whose custom role can manage **Libraries** could have done the same.

**Wednesday.** The pipeline reads the version again. The API now reports `completed` with `warn`, together with the `reason` from the failed scan. No field records the allowance, so this response cannot be told apart from an ordinary warning. The `warn` rules apply for as long as the API reports that value: the version can be made the served version, and members can receive it. The team promotes it.

**Thursday.** The owner allows a different version, whose scan had read `warn` from the start. Its `content_scan` stays exactly as it was.

**Friday.** Monday's version stops being allowed. The API goes back to the verdict of that version's newest completed scan, which is `fail`. Because the version is the served one, the plugin is withheld from members, and no earlier version is served in its place. A verdict of `unknown` would have had the same effect.